For a developer who wants the history of an eval hill-climb on a Claude app, round by round, chat messages are not the record to depend on, and the run may have been headless. The loop started by `/claude-api hillclimb` handles this by saving the per-round record to disk and refreshing it each time a round ends. Opening `narrative.md` shows it immediately, because the first thing in that file is the status table.